**Our company has several Claude organizations linked under one parent organization. I assumed a single Admin API key would let me tag projects across all of them. Is that right?**

That assumption is wrong for project tags. Each Claude organization linked under a parent organization needs an Admin API key of its own for requests to the beta project tag endpoints.

In practice, if three organizations are linked under your parent, plan for three Admin API keys. When you collect claude.ai project IDs, record which organization each project lives in, and have your tagging job pick that organization's key for the request instead of reusing one key for the whole list.